A self-hosted Claude Managed Agents session that exceeds the old release's limits ends permanently at its next turn after a rollback, so raised session size values belong in the pre-upgrade files too. The settings are `limits.max_event_read_bytes` and `limits.max_model_request_bytes`. Leave both out when the target is 0.16.x or earlier, because having either one present prevents those releases from starting.